**Scope names in the Zoom Conference Room Connector API**

Scope names in the Zoom Conference Room Connector (CRC) API are defined operation by operation, and they are frequently granular, according to the CRC reference (`crc.md`) in the Zoom plugin for Claude. The endpoint tables in that file show method, path, summary and operation ID, with no scope column. Its advice on scopes reads: "Check the API Hub operation page for the exact scopes before implementation."